# Turning a structured-output reply into native data: PHP, Ruby and Rust

A Claude Messages request that carries a raw JSON schema (a schema sent as plain JSON for structured outputs, the feature that makes the reply follow that schema) comes back with its JSON inside a text content block. How much work remains depends on the SDK language. The snippets assume a completed request whose schema has a string property called `email`.

In the Claude PHP SDK, the block is identified by class. `array_find()` scans `$message->content` for an instance of `\Anthropic\Messages\TextBlock`, and an exception covers the case where none exists. Passing `associative: true` to `json_decode()` produces an associative array.

```php
$textBlock = array_find($message->content, static fn ($block): bool => $block instanceof \Anthropic\Messages\TextBlock)
    ?? throw new \RuntimeException('Expected a text block in the response.');
$data = json_decode($textBlock->text, associative: true);
echo $data['email'];
```

Ruby identifies the block by its `type`, which is the symbol `:text`. `JSON.parse` then builds a hash keyed by strings, as in `{"name" => "John Smith", ...}`.

```ruby
text = response.content.find { it.type == :text }.text
data = JSON.parse(text)
puts data["email"]
```

The Claude Rust SDK folds both steps into one method. `parse_output()` parses the structured output, here into a `serde_json::Value`, and `?` passes any error up to the caller.

```rust
let data: Value = response.parse_output()?;
println!("{data:#}");
```

| SDK | Locating the text block | Decoding | Result |
|---|---|---|---|
| PHP | `instanceof \Anthropic\Messages\TextBlock` | `json_decode(..., associative: true)` | associative array |
| Ruby | `it.type == :text` | `JSON.parse` | hash with string keys |
| Rust | not needed | `response.parse_output()?` | for example, `serde_json::Value` |